**Path names versus orchestration patterns for Zoom Video SDK work**

Someone building on the Zoom Video SDK with the partner-built Zoom plugin for Claude has two places to look, depending on the need. Orchestration patterns are found in the `rest-api` skill's `examples/` directory, but path names seen there are not canonical. For discovering endpoints and taking inventory of them, the file to consult is `references/video-sdk-api.md`, which sets out this division itself.